`usage` is an object in a Claude Messages API response. Anthropic's example for the beta endpoint fills it with `input_tokens`, `output_tokens` and `output_tokens_details.thinking_tokens`; the cache fields `cache_creation_input_tokens`, `cache_read_input_tokens` and `cache_creation`, the last holding `ephemeral_1h_input_tokens` and `ephemeral_5m_input_tokens`; and `server_tool_use`, holding `web_fetch_requests` and `web_search_requests`. It also contains `iterations`, `fallback_credit`, `inference_geo`, `service_tier` and `speed`. An excerpt looks like this.

```json
"usage": {
  "input_tokens": 2095,
  "output_tokens": 503,
  "inference_geo": "global",
  "service_tier": "standard",
  "speed": "standard"
}
```